**Three surprises after disabling workflows on a Docker Compose host**

Dynamic workflows are a beta feature of self-hosted Claude Managed Agents in which the server runs an agent-written script, in the background, that starts many agents. These symptoms can follow an attempt to turn the feature off.

**Symptom: it is unclear whether the change took effect.**
Confirm that the setting is in the settings file and was applied. It does not belong in `.env`.

```yaml
workflows:
  enabled: false
```

Then try to create an agent with this multiagent configuration:

```json
{ "type": "multiagent_20261001", "workflows": { "type": "enabled" } }
```

A server with the feature off answers with a `400` error containing `this server runs no workflows`.

**Symptom: sessions for some agents no longer start.**
While the feature is off, no session can start with an agent that still has workflows. Find the agents of multiagent type `multiagent_20261001` and ask their owners to turn workflows off in each agent's workflow settings. If a scheduled deployment or a client still uses an earlier version of such an agent, its creator has to move it to the new version. Both steps are meant to precede the server change.

**Symptom: background work is still going.**
Runs that were open at the time of the change keep going until they finish or are ended. To see them, with their session IDs and run IDs, run this from the directory that holds `docker-compose.yml`:

```bash
docker compose exec cma-server sh -ec '
  case "$(uname -m)" in x86_64) plat=linux_amd64 ;; aarch64) plat=linux_arm64 ;; esac
  exec "/opt/cma-server/bin/$plat/cma-server" sched -config /etc/cma-server/config.yaml runs'
```

Either wait for the listed runs to complete or end each one.